A puzzle-game studio uses Claude Managed Agents for a hint character and wants the agent's reasoning to scroll by in a thought bubble. The developer asks the stream for early notice of thinking, receives one event, and waits for text that never comes.

With live previews enabled through `event_deltas[]=agent.thinking`, the stream emits only an `event_start`, which means that thinking has started. No `event_delta` events follow it. The buffered `agent.thinking` event that concludes the preview carries no thinking content either, so there is nothing to read out of it. It is a progress signal.

What the studio can build is an indicator: the thought bubble shows an animation when the `event_start` for `agent.thinking` arrives. For text that appears progressively, the connection should also request `agent.message`, whose previews do include deltas with the hint's words.